**An import that works without being listed**

After a move to `anthropic` 1.x, `import httpx2` succeeds in a Python project even if the manifest never mentions that package, since the SDK pulls it in. Direct imports still belong in the dependency list. The trap is renaming the old entry and keeping its number, as in going from `httpx>=0.27` to the same bound on the new name: the fork's versions begin at 2.0, so that figure does not carry over. Either mirror the version `anthropic` resolved (see `pip index versions httpx2`) or write:

```
httpx2>=2.0
```